**My plan didn't come along to the new session in VS Code. I thought it carried over?**

*I'd worked out a plan with Claude Code, moved on to a new session, and saw this:*

```
Plan not copied: The new session starts without a plan file.
```

This time it didn't carry over. Claude Code in VS Code shows that message to tell you the new session has no plan file, so you shouldn't expect the earlier plan to be there as a file.

What you do next depends on whether the plan still matters. If you need it, ask Claude to write the plan again in the new session. The step is conditional, so you can skip it when you have no further use for the plan.